Before recommending a new tool to her project team, Hannah, a research lead at a biotech company, wants a plain list of the drug data lookups that Claude could run for them.

The ChEMBL connector for Claude, which reaches EMBL-EBI's ChEMBL database of bioactive molecules, provides six primary tool calls:

- `compound_search` finds molecules by name, ChEMBL ID, or chemical structure.
- `target_search` queries biological targets such as proteins, enzymes, and receptors.
- `get_bioactivity` retrieves quantitative activity measurements for compound-target interactions.
- `get_mechanism` returns curated mechanism of action data for approved drugs.
- `drug_search` finds approved drugs and clinical candidates by therapeutic indication.
- `get_admet` supplies calculated molecular properties for judging drug-likeness.

Each tool opens a different facet of the database, so Hannah can match her team's questions about molecules, targets, potency, mechanisms, indications, and properties to a specific call.